**Reading the reason behind a 403 on a certificate lookup**

Dmitri's maintenance script prints only "403" when its tunnel certificate lookup fails, which leaves him guessing. He has been rerunning it by hand and would rather have the log say which error came back.

His script calls the beta Get Tunnel Certificate endpoint of the Claude Admin API, `GET /v1/organizations/tunnels/{tunnel_id}/certificates/{certificate_id}`, for an MCP tunnel. This endpoint lists one specific error code, `sandbox_egress_restricted`, which comes with HTTP status 403. The code appears in the response body as the value of `error.details.error_code`, so Dmitri should parse the body and log that field along with the status.

The script still needs a fallback branch, because any method can also return the general HTTP errors. The endpoint is also deprecated: it will be removed after a migration window, and `/v1/tunnels` on the Claude API supersedes it.